Two groups at a polling institute depend on the same older Claude model. The operations staff use it to sort open-ended survey answers into themes, and they only need the job to run. The methods researchers want that exact model, because they study how its labels compare with those of human coders over several years. Both groups now get errors.

They were calling `claude-sonnet-4-20250514`, Claude Sonnet 4, which Anthropic retired on June 15, 2026. All Claude API calls to it began returning an error that day.

The two needs have separate answers. For the sorting job, the recommended upgrade from Claude Sonnet 4 was Claude Sonnet 4.6. For the study, researchers could request ongoing access through the External Researcher Access Program, a route that also covered Claude Opus 4 (`claude-opus-4-20250514`), retired the same day. That access had to be requested.